**Code Review: Finding Workspaces by User Profile**

A teammate submitted this shell request against the Claude API's List Workspaces endpoint (`GET /v1/organizations/workspaces`, beta organization API). It should fetch a further page of Workspaces that have a given user profile attached. `CURSOR` held the `first_id` of the previous response.

```bash
curl -G https://api.anthropic.com/v1/organizations/workspaces \
    -d 'user_profile_ids[]=uprof_01SDCCSbTxrXDpWc1phhtcfK' \
    -d 'limit=5000' \
    -d "before_id=$CURSOR" \
    -H 'anthropic-version: 2026-10-21' \
    -H "Authorization: Bearer $ANTHROPIC_API_KEY"
```

**Comment 1: the page size is out of range.** The maximum for `limit` is `1000` and the minimum is `1`. Dropping the parameter would fall back to `20` items per page, so pick a valid number explicitly if larger pages are wanted.

**Comment 2: this cursor can't be combined with this filter.** On an unfiltered listing, pairing `first_id` with `before_id` is correct and returns the page immediately before that object. The `user_profile_ids[]` filter does not accept `before_id`, which leaves forward paging as the only option.

**Comment 3: changing direction changes the cursor value.** The `after_id` parameter returns the page immediately after the named object, so it should receive `last_id`, the final ID in the response's `data` list. Set `CURSOR` from `last_id`, guard against null, and omit the cursor on the first request.

**Comment 4: cap the profile list.** If this script later takes several profiles, `user_profile_ids[]` allows at most 10 `uprof_...` IDs.

Revised request:

```bash
curl -G https://api.anthropic.com/v1/organizations/workspaces \
    -d 'user_profile_ids[]=uprof_01SDCCSbTxrXDpWc1phhtcfK' \
    -d 'limit=1000' \
    -d "after_id=$CURSOR" \
    -H 'anthropic-version: 2026-10-21' \
    -H "Authorization: Bearer $ANTHROPIC_API_KEY"
```